**Q: My company has zero data retention with Claude. A friend at another firm says Claude gives her a secure login form and fetches codes from her email, but I see neither. Why?**

Zero data retention is the likely reason. Two features of Claude's browsers (the built-in browser in Claude Desktop and Claude in Chrome) aren't available in some organizations: the secure sign-in form, which is designed to keep passwords out of the conversation, and the feature that finds one-time sign-in codes in connected apps.

The organizations without them include those that have enabled any of these:

* HIPAA
* Zero data retention
* Customer-managed encryption keys

That list isn't exhaustive, so other organizations may lack the two features too.